The Zoom Meeting SDK varies in size by platform and by which CPU architectures a build includes. According to the SDK Size Optimization guide in the Zoom plugin for Claude (in Anthropic's `knowledge-work-plugins` repository), a universal iOS build, meaning one with all architectures, is about 107 MB. Android has three listed configurations: `arm64-v8a` together with `armeabi-v7a` comes to about 97-108 MB, `arm64-v8a` alone to about 71 MB, and `armeabi-v7a` alone to about 47 MB.